An account manager at an employee-onboarding software vendor proposes re-screening every client against Anthropic's latest roster and cutting off any that have vanished from it. The vendor offers Enterprise Frontier Safeguards (EFS), serves forty clients with it, and has five prospects waiting.

The EFS eligibility list works differently for the two groups. For the five prospects, which the vendor hasn't yet given the eligibility mark, the vendor checks for a new version of the list and uses the newest one.

The forty existing clients don't lose eligibility by dropping off a later version. A customer who was eligible when the vendor first served them with EFS stays eligible after coming off the list. The exception is when Anthropic tells the vendor otherwise.